**To save time, could our Owner archive the Claude Enterprise MCP tunnel while I'm still shutting down the stack?**

Don't overlap them. Removal runs in a set sequence, and each step has to be complete before the following one begins:

1. An Owner (Owner or Primary Owner) opens **Organization settings > Connectors** (claude.ai/admin-settings/connectors) and removes each custom connector that points at the tunnel domain.
2. You stop the tunnel stack on all of its installs.
3. The Owner archives the tunnel, revoking its tokens first.
4. You delete the stored credentials from each install.

Archiving is step 3, so the Owner waits until you confirm that the last install has stopped. Your shutdown likewise waits until the connectors are gone.